**Message threads and server-side fallback**

Message threads interact with server-side fallback, the Claude API beta that retries refused requests on another model, in two ways. First, the API might skip a fallback model on a thread. Second, a request that continues a thread has no part in sticky routing, the mechanism that sends later requests in a conversation straight to the fallback model that answered. Such a request neither starts sticky routing nor uses it.